**Worked example: a client update with the legal-clinic `status` skill**

Suppose a student at a law school housing clinic uses the legal-clinic plugin from Anthropic's claude-for-legal GitHub repository. The clinic has filed the client's answer and is waiting on the landlord's lawyer. The case notes also record a weakness in the client's position. The student runs:

```
/legal-clinic:status client
```

The skill calls for a plain-language letter covering what happened, what comes next, what the client needs to do and how to reach the clinic. The weakness raises a question that the skill declines to answer. It states that deciding what to tell the client is outside its job, especially for bad news or case weaknesses, because a status update reports status and is not strategic advice. The student discusses the matter with the professor first and speaks with the client afterward.

Supervision routing comes next. Because the letter is client communication, it is usually a flag trigger, which means it is marked for supervisory review. Had the student asked for an `internal` summary, there would be no flag, as the professor would be receiving that document anyway.

The skill then tells Claude to end with the next-steps decision tree, a menu of options defined in the `## Outputs` section of the plugin's CLAUDE.md config file. The tree has five default branches: draft the X, escalate, get more facts, watch and wait, and something else. These are "a starting point, not a lock-in," so the options are to be tailored to the letter that was just drafted. The tree is what the skill delivers, and the lawyer chooses among its branches.